`zoom/meetingsdk-headless-linux-sample` is the official sample repository that the partner-built Zoom plugin's bot-authentication reference recommends for headless Linux bots. It runs with `docker compose up` and is configured in `sample.config.toml`. The meeting is given as either a `join_url` or a `meeting_id` with `password`, and both tokens are optional: ZAK (Zoom Access Key) for authenticated joins, OBF (On-Behalf-Of) for external meetings.

```toml
[credentials]
client_id = "YOUR_CLIENT_ID"
client_secret = "YOUR_CLIENT_SECRET"

[meeting]
join_url = "https://zoom.us/j/123456789?pwd=xxx"
# OR
meeting_id = 123456789
password = "abc123"

# Optional tokens
zak_token = "..."   # For authenticated joins
obf_token = "..."   # For external meetings
```